**"Your organization's policy applies on this computer again."**

A Claude Desktop session adds this line after it has shown the missing-limit message and every limit from the organization's policy is back in place. The earlier message, which begins `Your organization's policy isn't fully applied on this computer`, may itself appear mid-session. Late appearance comes from a recheck in Claude Desktop 19.56994.0 or later: if Claude Code says it doesn't apply the policy values that Claude Desktop sent, Claude Desktop checks again following every turn.